**Worked example: how League automated prompt rewriting with Claude**

Dan Galperin, CEO and Co-founder of the healthcare software company League, gave this project as the hardest problem his engineering team has handed Claude. Every detail below is his account, from Anthropic's customer Q&A with League.

**The problem.** League builds AI agents into the member experiences it ships, and an internal system scores how well each agent performs. A bad score showed that something was off but not how to fix it, so an engineer had to rewrite the agent's prompt by hand and guess. The team set out to build something that reads the scores and rewrites the prompt itself.

**The constraints.** Galperin said the result "is not a feature. It is a small machine-learning system." It has to turn a critique of a bad answer into an actual edit. It has to be stopped from writing a prompt that aces the test cases but fails on real work. It also spans four codebases in two languages.

**Step 1: exploration.** A session with Fable running parallel agents worked out what to build, and it produced the biggest transcript anyone at League has on disk. During that early exploration, Claude arrived at an approach matching GEPA, a published prompt-evolution technique that nobody had pointed it to, and then ran the check that confirmed the two were the same.

**Step 2: implementation.** The work was deliberately broken into eight stacked pull requests, meaning proposed code changes layered on one another, so that each layer could be reviewed on its own.

**Outcome.** All eight merged, at roughly 48,000 lines across 271 files. A failing agent now gets its prompt rewritten automatically.